## What curl's write errors mean during a Claude Code install

Claude Code's install commands use curl in two ways. Some pipe a download into another program, and some save it to disk. The message `Failure writing output to destination` can appear in both, so the command that produced it matters as much as the text.

The piped form is the macOS and Linux installer, which downloads a script and hands it to Bash for execution:

```bash
curl -fsSL https://claude.ai/install.sh | bash
```

Here `curl: (56) Failure writing output to destination` and `curl: (23) Failure writing output to destination` both say that Bash never received the whole script. Code 56 points to an interrupted download. Code 23 means that curl could not write its data to the pipe, usually because Bash exited early. The next step is to test whether `downloads.claude.ai` is reachable. A reachable server suggests an intermittent failure, so retry the command. An alternative install method is also an option.

In the saving form, `curl: (23) client returned ERROR on write` or `curl: (23) Failure writing output to destination` means that curl couldn't write the file and needs a folder it can write to. Two commands are affected.

The Windows CMD installer saves `install.cmd` in the current folder. When no `Failed to ...` line follows the curl error, you may lack permission to write there, as in `C:\Windows\System32` or `C:\`. Run `cd /d "%USERPROFILE%"` and repeat the install.

The apt signing key download on Linux, used for Claude Code packages and for the desktop app, should be copied again with its `sudo`. A missing folder in the key path is created with `sudo install -d -m 0755` followed by that folder's path.